**Q:** Curious whether Sourcegraph ever tried feeding Cody anything besides code. Did it?

**A:** Anthropic's case study on Sourcegraph reported that the company had launched an experimental project along those lines. The project aimed to bring more context sources, such as system monitoring metrics, into Sourcegraph's integrated development environment, in order to enhance the accuracy and relevancy of code suggestions from Cody, its AI coding assistant. The improvement was to take advantage of the large 200K context window available in every Claude 3 model. The case study presented it as part of Sourcegraph's plans to expand Cody's capabilities, not as a finished feature.